**How the Anthropic Terraform provider defines a breaking change**

The repository anthropics/terraform-provider-anthropic holds the Terraform provider, in public beta, that manages an Anthropic organization and Claude Managed Agents resources as code. Its REVIEW.md file sets the order in which a pull request is examined: breaking changes come first, and everything else comes second. The stated reason is that people apply configurations and state they wrote months ago, unattended, gated on this command:

```
terraform plan -detailed-exitcode
```

The definition starts by treating the base branch as released. A provider then has three things to stay compatible with: the configurations people wrote, the state Terraform recorded for them under the old provider, and what an apply did. A change is breaking when it makes any one of the three work worse with a provider built from the head than with one built from the base.

REVIEW.md sorts such changes into five classes:

1. The configuration is no longer valid.
2. The same configuration plans differently.
3. Existing state no longer reads, or reads as something else.
4. The same plan applies differently.
5. Requirements rise.

What the file lists under these headings are examples, not a closed list. The test behind them is whether an existing user is worse off, and if so the change counts.

Each break is reported as its own finding, and that finding is blocking, at the highest severity the reviewer has (Important, fix before merge). It is never reported as a nit. Neither the version number nor how intentional the change looks alters this. REVIEW.md defines two allowed cases, and they are the only exceptions to the rule.